Eight input messages reach an app from the video area in Custom UI mode of the Zoom Meeting SDK for Windows, sent on by the SDK through callbacks after its child window intercepts them. They cover pointer movement, entry and exit, left button down, up and double-click, right button up, and key down. The Zoom plugin for Claude lists them by name:

```
Forwarded messages:
  WM_MOUSEMOVE, WM_MOUSEENTER, WM_MOUSELEAVE,
  WM_LBUTTONDOWN, WM_LBUTTONUP, WM_RBUTTONUP,
  WM_LBUTTONDBLCLK, WM_KEYDOWN
```